**What signature does a hook function need in the TypeScript Agent SDK?**

I wrote a plain synchronous function with one argument and I'm not sure it's right.

A hook function has the type `HookCallback`, which returns a promise and is given three arguments:

```typescript
type HookCallback = (
  input: HookInput, // Union of all hook input types
  toolUseID: string | undefined,
  options: { signal: AbortSignal }
) => Promise<HookJSONOutput>;
```

The first, `input`, is a `HookInput`, the union of all hook input types. The second, `toolUseID`, is a string that can also be `undefined`, so your code should handle both. The third is an options object that holds `signal`, an `AbortSignal`. A synchronous return value doesn't match the type: the function must return a `Promise` that resolves to `HookJSONOutput`.